A logistics firm runs its warehouse-shift scheduler through Claude Platform on AWS and a separate parts-lookup tool through Claude Models on Google Cloud (Anthropic managed). The developer assumes that each cloud needs its own shutdown calendar and starts searching for two.

One list covers both. The dates on Anthropic's model deprecations page apply to all four Anthropic-operated platforms: the Claude API, Claude Platform on AWS, Claude Models on Google Cloud (Anthropic managed), and Microsoft Foundry. If one of the four has a different date for a model, the page states that date along with the platform's name.

Claude Opus 4.5 shows how this looks. Its January 22, 2027 retirement applies to both of the firm's platforms, while Microsoft Foundry has February 22, 2027 for Azure subscriptions that sent requests to the model before January 22, 2027. Amazon Bedrock and Claude Models on Google Cloud (Google managed) are not covered by these dates.